`mcp__plugin_asana_asana__*` is a wildcard entry for the `allowed-tools` frontmatter field of a Claude Code plugin command. Instead of naming one MCP (Model Context Protocol) tool, it pre-allows every tool from the Asana plugin's `asana` server. The plugin-dev tool-usage reference labels wildcards "Use Sparingly" and cautions: "Only use wildcards if the command truly needs access to all tools from a server."

```markdown
---
allowed-tools: ["mcp__plugin_asana_asana__*"]
---
```